**I enabled resumption but my short test response has no token**

*To try Resumable Messages on the Claude API quickly, I used a tiny prompt with a short response. No resumption token came back. Isn't one guaranteed once the feature is on?*

A token isn't guaranteed. Resumable Messages (beta, header `resumption-2026-10-08`) is intended for long responses, and a short response might not get a resumption token, which is the value you send back to continue a paused turn. A small test is therefore a poor check of your setup. Try a long task, such as a 20,000-word guide with `max_tokens` set to 32768. Your code should also handle a response that arrives without a token, since a turn with no token can be left unfinished.